**`aia-generation` on how regimes classify AI risk**

The `aia-generation` skill in Anthropic's ai-governance-legal plugin observes that many AI regulatory regimes distinguish by risk tier, affected population and decision consequentiality, and it has Claude research the specific criteria. It also notes that most regimes treat employee data as personal data and employee monitoring as consequential. For that reason it says, "don't assume internal-only systems are out of scope."